**Q: Minimum fields for a plain pick-one enum under SEP-1330's meta-schema?**

You need two: `type` and `enum`. SEP-1330, the Model Context Protocol (MCP) elicitation enum proposal created on 2025-08-11, calls this variety `UntitledSingleSelectEnumSchema`, meaning one choice from values that have no separate display names. Its `type` must be the constant `"string"`, and `enum` must be an array of strings holding at least one item. The strings `title` and `description` are optional. Because the definition sets `additionalProperties: false`, other properties are not allowed.

```json
{
  "type": "string",
  "title": "Color Selection",
  "description": "Choose your favorite color",
  "enum": ["Red", "Green", "Blue"]
}
```

SEP-1330 is a historical record of the accepted design, so confirm present rules in the current MCP specification.